**`Background this session?` for monitors and artifact replies**

Claude Code's `Background this session?` dialog appears on pressing `←` when the session has work that can't move to the background session, such as a running monitor. It names the background work that Claude Code would stop and, separately, counts the tasks that carry over. The dialog also appears when Claude is replying on its own to comments on an artifact; those replies stop if the session is backgrounded anyway. Choosing `Stay` lets the work finish first. Backgrounding belongs to agent view, which is in research preview.